`refreshInterval` is an optional field of the Claude Code `statusLine` setting that re-runs your status line command every N seconds, on top of the event-driven updates. Its minimum value is `1`. Left unset, the command runs only on events. Set it when the status line shows time-based data such as a clock, or when background subagents change git state while the main session is idle.

```json
{
  "statusLine": {
    "type": "command",
    "command": "~/.claude/statusline.sh",
    "refreshInterval": 1
  }
}
```